# Reading a generated tool definition back to its Java source

The Anthropic Java SDK's tool runner, a beta helper that executes tools when Claude calls them, builds each tool definition from an input class. Here is one such definition:

```json
{
  "name": "calculate_sum",
  "description": "Add two numbers together",
  "input_schema": {
    "type": "object",
    "properties": {
      "a": { "description": "First number", "type": "number" },
      "b": { "description": "Second number", "type": "number" }
    },
    "required": ["a", "b"],
    "additionalProperties": false
  },
  "strict": true
}
```

Nobody typed that JSON. It came from this class:

```java
@JsonClassDescription("Add two numbers together")
static class CalculateSum {
    @JsonPropertyDescription("First number")
    public double a;

    @JsonPropertyDescription("Second number")
    public double b;
}
```

Most lines can be traced to something visible in the class. The name `calculate_sum` is `CalculateSum` in snake case. The top-level `description` repeats the `@JsonClassDescription` text, and the descriptions of `a` and `b` repeat the `@JsonPropertyDescription` text on each public field. Both annotations are imported from `com.fasterxml.jackson.annotation`. The two `double` fields appear with type `number`.

Three entries have no matching annotation. The SDK lists both fields under `required`, sets `"additionalProperties": false` on this schema, and marks the tool `"strict": true`, which is the setting for strict tool use. The Java SDK applies the strict marker to the tool definitions that it generates for the tool runner.

This tracing exercise depends on the language. The Ruby SDK also derives JSON schema from a class, but its starting point is an `Anthropic::BaseModel` subclass. The PHP SDK has nothing to trace back, because the developer writes the schema as an array and passes it in the `definition` argument of `BetaRunnableTool`.